When Claude Code Review doesn't start a review on a pull request, Claude can leave a brief explanation of the reason along with the next step to take. These messages appear by default and are called tip comments. An organization that prefers not to see them on its pull requests switches off the setting named **Show tips on pull requests**.